A column such as `created_at` needs no write-up in a data-domain reference file, because it counts as obvious; column-level detail is reserved for the important columns. Table coverage is selective too: documentation begins with the tables queried most often instead of attempting every table. Both pieces of advice come from the tips attached to the Domain Reference File Template in the data-context-extractor skill, which belongs to Anthropic's Data Analyst plugin.